**I run the platform team, and app developers write the actual Claude calls. Do I get any central say over the inference location on Claude Platform on AWS, or is it all in their code?**

Both levels exist. Developers can choose the inference geography (US or Global) for a single call with the `inference_geo` request parameter, which Claude 4.6 and later models support. Earlier models return a 400 error when they receive it.

Your controls sit on the workspace, as `allowed_inference_geos` and `default_inference_geo`. When `default_inference_geo` is configured, it supplies the geography for any request that leaves `inference_geo` out. If the workspace has no default and the request names no geography, the request uses `global`. Keep cost in mind when you pick a default: US has a 1.1x pricing multiplier, and Global is priced at the standard rate.